Every time Dev's test-suite tool runs for more than a few moments, the call dies with a timeout. He is a platform engineer exposing the company's test runner through a Model Context Protocol (MCP) server, and he has been raising timeout settings wherever he can find them, without lasting success.

The cause is blocking itself. Holding a request open ties up a connection for the entire operation, and many clients and transport intermediaries enforce timeouts that make this impractical beyond a few seconds.

MCP Tasks, the extension for asynchronous long-running MCP operations, removes the need for a long-lived connection. When the client has declared the `io.modelcontextprotocol/tasks` capability, Dev's server can return a task handle (a `CreateTaskResult` with a `taskId`) instead of waiting for the tests to end. The client then polls with `tasks/get` until the run finishes.